**Q: My teammates and I want to draft a document together, live, with Claude helping. Is there something built for that?**

Claude Docs fits this need. It creates documents that you write with Claude and your team in real time. You can request a doc in the unified Claude experience, which brings chat and Claude Cowork into one conversation. Change the text yourself or tell Claude what to revise, then share the doc by link or export it.

For visuals and mockups, ask for Claude Design instead, and for presentations, Claude Slides. Unified Claude is available on Pro, Max, and Ultra plans, and on Team and Enterprise plans where **Chat and Cowork unified** is turned on. An Owner can tell you whether it's on for you.